**What exactly is a "task" in the Claude tab?**

*I keep seeing the word "task" in Claude Desktop at work, and it looks just like a normal conversation to me. What's the difference from a chat?*

A task is a conversation, so the resemblance makes sense. In Unified Claude, the feature of Claude Desktop on third-party platforms (3P) that puts chats and tasks in one **Claude** tab, the difference is the tools: Claude has more of them in a task than in a chat. For example, Claude can create and change files in folders that you attach, and it can create scheduled tasks. With Unified Claude on in current versions, each message that you send from the home screen starts a task.